**If the SDK falls back to another model mid-stream, do I get a second stream to parse?**

*I'm building a chat UI on the Claude API and plan to use the SDK middleware that retries refusals on other models. Will my parser see two messages?*

It sees one. The client-side refusal fallback middleware (beta), which retries a request that ends with `stop_reason: "refusal"` on models you list, adds the fallback model's events to the stream you already have open. That stream carries a single `message_start`, a `fallback` block at each handover from one model to the next, and `usage.iterations` in the final `message_delta`. The middleware is available in the Python, TypeScript, C#, Go, Java, PHP, and Ruby SDKs, for Create a Message calls through the beta namespace.